A "Reset to defaults" button in a bank's internal admin console sends `null` for Claude's Slack settings. It works on a fresh channel, yet it returns `400` on the trading desk's channel, where Claude was earlier set to answer only @-mentions.

The cause is `reply_mode`, the setting for how Claude takes part in a channel in the Claude Tag API (beta, for Claude Enterprise organizations only). Once a channel stores a reply mode, it can't be cleared, and `null` is refused with `400`. The same `null` changes nothing on a workspace or on a channel that stores no reply mode, which explains the fresh channel.

To bring back Claude's default behavior, the button stores `automatic` through Update Slack Channel:

```json
{"settings": {"reply_mode": {"type": "automatic"}}}
```

Under `automatic`, Claude reads the channel and replies when it can help, but it can stop reading a quiet or busy channel on its own.